Paying a premium in exchange for quicker output is a trade available with Claude Fable 5.2. If a Messages API integration that calls `claude-fable-5-2` would benefit from output arriving sooner, and the higher price is acceptable for that workload, Claude Platform has a feature for the purpose. It is called fast mode.